A user who wants a practice-area workflow is told at the outset to install a `legal-*` plugin directly, because the hub plugin has a different job: discovering, installing and managing legal skills contributed by the community. To look at what is available, the user can run `/legal-builder-hub:registry-browser`. This guidance is the short preamble Claude shows before any questions in the cold-start-interview skill of `legal-builder-hub`, from the anthropics/claude-for-legal repository.